Late in a sprint, a backend engineer at a law firm's IT group is setting up a configuration file and needs to know what address to put at the front of every call to Zoom. A colleague has also mentioned a query-style interface, and he wonders whether it lives at the same place.

It does not. According to the API Architecture reference in the Zoom Plugin, a partner-built Claude plugin in Anthropic's knowledge-work-plugins repository, all Zoom REST API requests use HTTPS with the API version `/v2` in the path:

```
https://api.zoom.us/v2/
```

Zoom GraphQL uses a separate endpoint with its own version number:

```
https://api.zoom.us/v3/graphql
```

His configuration therefore needs two values: the `/v2/` base for REST calls, and the `/v3/graphql` address for any GraphQL requests.